**Q: How does version pinning work for skills on a Terraform-managed Anthropic agent? What happens if I pin one and later delete that line?**

Both kinds of entry in the `skills` list of the `anthropic_beta_agent` resource, `skills.anthropic` and `skills.custom`, accept an optional `version`. It is a String that names the skill version to pin, and it defaults to latest if omitted. Removing the attribute from your configuration later keeps the current value, so deleting the line does not by itself move the skill to a newer version. One warning applies in the Anthropic Terraform provider: once the attribute is removed, editing the list entry or moving it within the list can reset the version.